**Q: My team is comfortable with one coding agent at a time. If we move to several working together, I assume we'll need new skills and different tooling too. Is that Anthropic's view?**

Yes, on both counts. Anthropic's 2026 Agentic Coding Trends Report says that harnessing multiple agents acting together will require new skills in three areas: task decomposition, agent specialization and coordination protocols. On the tooling side, it names two needs. One is development environments that show the status of multiple concurrent agent sessions. The other is version control workflows that handle simultaneous agent-generated contributions. The report lists these requirements alongside its prediction that organizations will run coordinated teams of agents in 2026.